Quiet hours are time windows a Claude user has reserved for something else. When the user opens Claude during one of them, a reminder appears saying that they set this time aside. The user can choose "Continue" to proceed or can come back later. Quiet hours are an optional setting in beta on the Free, Pro, Max, and Ultra plans.